Two sisters compare notes over dinner. One is a freelance illustrator who wonders whether her Claude plan lets her turn a commission tracker into a program on her Mac. The other works for an organization that runs Claude in a hybrid deployment and wants the same thing for a project checklist. Both tools are Claude artifacts.

The illustrator can go ahead. Installing Claude artifacts as apps, a beta feature announced on November 24, 2026, is available on all plans in Claude Desktop on Mac and Windows. She selects "Install as app" in the artifact's menu.

Her sister can't. Two kinds of organization are excluded from installing artifacts as apps: those with HIPAA-ready configurations and those with hybrid deployments.